**Am I right that every change in the single-agent-loop-kit plan closes with a keep, fix or revert call?**

Yes, those are the three options. In Anthropic's single-agent-loop-kit repository, each change block in the `skill/templates/PLAN.md` template finishes with these two lines:

```
- Decision (who, when): keep / fix / revert
- Left open after the decision:
```

The decision line names the outcome and also notes who decided and when. One more field follows it, for whatever was left open after the decision was made. The outcome feeds back into the plan's worklist, the ordered list of changes, where each variant is compared with the last one that was kept and a reverted variant is skipped.